The `max_tokens` limit (`maxTokens` in Java and PHP, `MaxTokens` in C# and Go) should be about double the output that you expect when a Claude Sonnet 5.6 request uses structured outputs or strict tool use. Count thinking as part of that expected output. The margin is needed because such a response can consume more output tokens than it actually returns, so the visible length of the result understates usage.